Whether a member of a Claude Enterprise organization can use a capability depends on four checks: any override Anthropic has set at the platform level, the organization-wide toggle, the permissions in the member's custom roles, and the member's own settings. The strictest of these decides the outcome. Together they form the four-level precedence chain for feature access, which doesn't cover admin permissions.